**Model selection in Claude Code 2.1.251**

Claude Code 2.1.251, released on August 28, 2026, changed several rules about which model runs and what happens when the model changes.

The starting model moved for one group of customers. Seat-based Enterprise subscriptions got Opus 5 as their default, which matched the other premium plans.

Effort became a per-model preference. The `/effort` command began saving the default effort level separately for each model, so a user who switched from one model to another found each model's own setting intact.

The switch itself became an event that hooks could act on. Two hook events arrived, `PreModelSwitch` and `PostModelSwitch`, to block, confirm, or annotate a model switch. Hooks that run on `SessionStart` when a session resumes also received two new inputs: how stale the session was and the estimated cost of re-caching it.

Subagents, the workers that Claude starts inside a session, followed a new order of precedence. The `CLAUDE_CODE_SUBAGENT_MODEL` environment variable had overridden every other choice. From 2.1.251 it set only the default subagent model, and both the `model:` field of an agent definition and an explicit model given at spawn time took precedence over it.

The active model also decided how commits were attributed. When Claude Code did not recognize the active model as a Claude model, as with a third-party model served behind a custom `ANTHROPIC_BASE_URL`, the default commit trailer became:

```
Co-Authored-By: Claude Code
```

That change was limited to unrecognized models.